**Q: What does the `tools` entry look like once I convert from `computer_20251124` to the new computer use toolset? Which old fields carry over?**

Only `type` survives, with a new value. Here is an old entry:

```json
{
  "type": "computer_20251124",
  "name": "computer",
  "display_width_px": 1024,
  "display_height_px": 768,
  "display_number": 1
}
```

And its replacement, accepting the defaults:

```json
{ "type": "computer_toolset_20260801" }
```

Delete `name`, `display_width_px`, `display_height_px`, `display_number` and, if you set it, `enable_zoom`. These aren't harmless leftovers, because the toolset rejects each of the five fields. The toolset takes no display dimensions at all, so resizing screenshots and scaling coordinates happen in your application code. Note that this minimal entry leaves zoom on.